To see GitHub Copilot's agent mode powered by Claude and working with MCP integrations, viewers can turn to a live demonstration included in an on-demand webinar on claude.com. That demo belongs to a technical deep dive on VS Code's full MCP implementation, with featured speakers Theo Chu of Anthropic and Harald Kirschner and Burke Holland of Microsoft. Its title is "Building the future of AI coding with MCP in VS Code and Claude."